**Faster drafts: pay more, or think less?**

Sports reporters using a newsroom tool wait for Claude to write out long match drafts minutes before deadline. The editor wants text sooner and asks the developer what it would cost.

Claude Platform offers two different routes to speed. Fast mode delivers up to 2.5x higher output speed, at premium pricing, and only on supported Claude models. The 2.5x figure is an upper limit, and the bill goes up. The effort parameter, available on several Claude models, gives up some intelligence in exchange for both speed and lower cost.

The choice depends on what the newsroom will trade. If there is budget to spend on speed, the developer confirms that the model supports fast mode and uses it. If the budget is fixed, the developer lowers effort and checks draft quality with evals.